**`tags` names are case-sensitive**

`tags`, the field in which code names tag keys when it sets project tags through the beta Claude Admin API, is matched against each tag key's `key` character for character, with letter case counted. If a key's `key` is `region`, then `Region` in `tags` is not a match. Values get the same strict comparison, and one piece of text written in two different Unicode forms is treated as two separate values.